A TypeScript developer on Amazon Bedrock who wants the SDK release that added `claude-sonnet-5-5` is looking for the one dated 2026-09-28, version 0.34.0. The deprecation marking on Claude Opus 4.1 goes back to 2026-06-05 and version 0.30.0, while the removal of older deprecated models happened earlier, on 2025-08-05, in version 0.24.0. All three are releases of Anthropic's `@anthropic-ai/bedrock-sdk`.